`policy_reloaded` decides what an agent does after an OpenShell `/wait` call returns `status: "approved"`, according to NVIDIA's Policy Advisor guide (v0.1.2). When it is `true`, the agent retries the denied action. Another `policy_denied` means re-reading the denial, since the rule may not match, and any other failure goes to the user. When it is `false`, the agent re-issues the call once:

```
GET /v1/proposals/{chunk_id}/wait?timeout=30
```

If the value is still `false`, the agent surfaces this to the user and neither retries blind nor loops tightly.